A team that wants all its members to run Claude Code with matching permissions, hooks and plugin marketplace can ship that configuration with the code. Committing the settings means each clone of the repository carries them, although allow rules and marketplace entries wait until the person has trusted that folder. The file to create and commit is `.claude/settings.json`, located at the repository's top level.